**New schema in production, latency alert fired once, then nothing. Bug?** *Claude Opus 5, structured outputs, Claude API.*

That pattern is expected. On Claude Opus 5, as on Claude Mythos Preview and all models with a version of 5.5 or lower, the Claude API has to compile a JSON schema into a grammar the first time you use that specific schema. The request that triggers compilation carries additional latency.

After that, the compiled grammar sits in an automatic cache for 24 hours from last use, so follow-up requests are much faster. A change to the schema's structure invalidates the cached grammar, so expect the extra latency again on the first request after such a release. Edits limited to `description` fields leave the cache intact.